**Giving PR Steward standing instructions for all your pull requests**

Some preferences apply to every GitHub pull request you open, such as these:

```text
Keep commits small.
Don't reply to reviewers for me.
```

You can save them once on claude.ai for Claude Code's PR Steward agent, with a limit of 1,000 characters. The **Edit** button that opens the field doesn't appear while the **Off** option is selected, so pick a different option first in that case. Type the text and finish with **Save changes**. The field is in **Settings > Code** under **PR Steward**, and it's named **Instructions for Steward**.